**Q: We have a pile of prompts tuned for Claude Sonnet 4.6. Do we have to rewrite them all before trying Claude Sonnet 5?**

No. Claude Sonnet 5 performs well out of the box on existing Claude Sonnet 4.6 prompts, so you can start with what you already have. Its particular strengths are coding and agentic tasks.

Rather than planning a full rewrite, look at the specific behaviors that most often require tuning. These include response length, which Claude Sonnet 5 calibrates to the complexity of the task, and the effort parameter, which trades intelligence against token spend. Adaptive thinking is another: it is on by default on Claude Sonnet 5, whereas Claude Sonnet 4.6 ran without thinking when a request had no `thinking` field.